**A while back Claude ran `pkill -f` on my Linux box and took down its own Claude Code session. Can that still happen?**

Claude Code has guarded against this on Linux since v2.1.214. When a Bash tool call contains a `pkill` or `pkill -f` command, Claude Code tests the pattern with `pgrep`. If its own process ID shows up among the matches, it refuses to run the command. What you saw was the behavior before v2.1.214, when the command ran on Linux and a matching pattern killed the session in the middle of a turn. The refusal happens on Linux only, so don't expect it on other operating systems. It is triggered by a pattern that matches the Claude Code process itself.